**Why does one group target give 400 and another give 404?**

*I'm assigning plugin access per group in our Claude Enterprise org. One request failed with 400, another with 404, and I thought they meant the same thing.*

They point to different problems. In Plugins API installation-setting paths, `{target}` has two valid forms: the literal `organization`, or a group ID beginning with `rbac_group_`. Any other value returns `400`.

A `404` when setting a group means the group is not one your organization can see in `GET /v1/organizations/rbac_groups`. That endpoint is where group IDs come from, and it needs the `read:rbac_groups` scope. Also check the plugin, because these endpoints return `404` for member-owned plugins too.